Claude Platform's MCP tunnels ship with strong architectural defaults: connectivity is outbound-only, encryption is end-to-end, and IPs are validated. Those defaults do not settle everything, because the overall security of the tunnel stack also depends on the way it is configured and operated. The feature is in research preview, and trying it requires requesting access at https://claude.com/form/mcp-tunnels.